**Q: What does the Finance plugin for Claude Cowork actually cover?**

The Finance plugin streamlines finance and accounting workflows in Claude Cowork, from journal entries and reconciliation through financial statements and variance analysis. It is meant to speed up audit prep and month-end close and to help keep the books clean. The plugin ships with the `/journal-entry` skill plus seven other close-week skills, which serve as a starting point that you can customize. For reconciliation work, it already knows how to match across ledgers and how to structure a journal entry. One of the other included skills is `/variance-analysis`, which explains financial variances by driver.